`run_loop.py` and `run_eval.py` are the scripts for description optimization in the skill-creator skill from anthropics/claude-plugins-official, the step that tunes a skill's description for better triggering accuracy. The skill says this should work in Cowork just fine, since it uses `claude -p` via subprocess and not a browser. It also asks Claude to save the step until it has fully finished making the skill and the user agrees the skill is in good shape.